An explicit `thinking: ['type' => 'adaptive']` is allowed but redundant when the Anthropic PHP SDK calls Claude Opus 5.6, Claude Sonnet 5.6 or Claude Opus 5.5. The argument configures extended thinking, the reasoning Claude does before it answers, and these three models think on every request. Sending the adaptive value and omitting the argument have the same effect, so the call below, made with an `Anthropic\Client`, already gets thinking.

```php
$message = $client->messages->create(
    model: 'claude-opus-5-6',
    maxTokens: 16000,
    messages: [
        ['role' => 'user', 'content' => 'Which is larger, 17 * 24 or 19 * 21?'],
    ],
);
```